**There's a dead link in the MCP docs. I'm not in the GitHub org, so how much process do I have to go through?**

One issue is enough. For a small fix to the Model Context Protocol (MCP) specification or docs, such as a typo, a broken link or a small specification bug, someone outside the `modelcontextprotocol` GitHub organization opens an issue in the specification repository with the "Report a bug" form and describes the fix. The form is at github.com/modelcontextprotocol/modelcontextprotocol/issues/new?template=bug_report.yml. No branch is needed.

Anything other than a small fix gets raised in the channel of the relevant working group, or in `#general` on the MCP Discord. A member or maintainer can pick it up from there.